**Our UI has a "paused" badge per workflow run, and some badges never clear. We only clear them on `status_running`. What are we missing?**

The ending event. In Claude Managed Agents (beta), a dynamic workflow run that ends while paused goes straight to `workflow_run.status_ended` with no `workflow_run.status_running` in between. Clear the badge on either event.

There's a related trap on the setting side. If someone sends an interrupt while the session's budget already has the runs paused, the interrupt ends no run, and no second `workflow_run.status_idle` follows, because the runs are paused already. Your code shouldn't wait for a new idle event to acknowledge that interrupt; the badge simply stays as it was until the run resumes or ends.